**Writing a Python wrapper for Claude Enterprise group membership. Do the SDK's add and remove methods share a signature?**

They don't; the argument order is flipped. For these Admin API calls in the Python SDK, `members.add` takes the group ID positionally and `user_id` as a keyword. `members.remove` takes the user ID positionally and the group as the `rbac_group_id` keyword. A wrapper can hide the difference:

```python
client = anthropic.Anthropic()

def join_group(group_id, user_id):
    return client.beta.organization.rbac_groups.members.add(group_id, user_id=user_id)

def leave_group(group_id, user_id):
    return client.beta.organization.rbac_groups.members.remove(
        user_id, rbac_group_id=group_id
    )
```

Both calls require the `write:rbac_groups` scope, and both return 400 for `scim` groups, whose membership your identity provider manages.